A field that Claude Code doesn't recognize in `marketplace.json`, the file that defines a plugin marketplace, is reported as a warning. The field might sit at the top level next to `name`, `owner` and `plugins`, or inside one of the plugin entries next to `name`, `source` and `description`. In either position, the warning about the unknown field shows up in the output of `claude plugin validate` when you run that command on the marketplace directory.